It is early February 2027, and Graham, the administrator for an accounting practice, has tested every model his staff can pick. One model that the tax team depends on still gets no review from the provider when Claude acts without asking. He needs a fallback.

The practice uses Claude Desktop on 3P. Until February 16, 2027, at 10 AM Pacific Time (18:00 UTC), Claude Code's built-in safety check reviews Auto mode actions that the provider doesn't. After it ends, an action that needs a review and doesn't get one waits for a user's approval or doesn't run. If the provider still doesn't review actions for a model that users need by the time the check ends, the administrator should turn off **Allow Auto mode**, whose key is `autoModeEnabled`. That removes Auto mode from the Claude tab and the Code tab once each user quits and reopens Claude Desktop.